Background agent notifications in Claude Code began reporting three more situations in version 2.1.299 (October 14, 2026). They now say when an agent is only waiting on its own background work, when it got a message too late for its result, and when it was stopped by a usage limit.